While building a static site generator that lets Claude write pages to disk, a developer searches for a request-wide switch that makes long tool inputs show up progressively. He then tries placing it among the tool's input properties. The Claude API setting he wants, `eager_input_streaming`, belongs on the individual tool definition, at the top level beside `name`, `description` and `input_schema`.

```json
{
  "name": "write_file",
  "description": "Write text to a file",
  "eager_input_streaming": true,
  "input_schema": {
    "type": "object",
    "properties": {
      "path": {"type": "string"},
      "contents": {"type": "string", "description": "Full file contents"}
    },
    "required": ["path", "contents"]
  }
}
```

The schema lists only the real inputs, `path` and `contents`. Setting the field turns off input buffering for `write_file` alone, so each other user-defined tool needs its own copy. It takes effect on streamed requests and is ignored otherwise. His client must be able to handle invalid JSON.